Two colleagues are pairing on a board-game rulebook proofreader. The designer wants to follow the agent's work in a browser, the engineer prefers a terminal, and at present both wait for the final output.

Claude Managed Agents supports both ways of watching a session, the running instance of their agent. The engineer streams its events with the `ant` CLI:

```sh
ant beta:sessions:events stream --session-id "$SID" --format yaml
```

The designer opens the trace view in the Anthropic Console, which exists for every session and streams tool calls and messages in real time:

```
https://platform.claude.com/workspaces/{workspace}/agents/sessions/{session_id}
```

`{workspace}` is the workspace that the API key belongs to. The value `default` fits only when that is the organization's Default workspace, and any other workspace needs its ID. Printing this URL immediately after creating the session lets the designer click through while the proofreading is under way.